Copy, paste into a scratch file, save, open in a browser: that is how a developer inspects each circuit diagram from his Claude-powered electronics tutor, which puts the drawing's markup in a code fence inside its reply.

The full report viewer of the `/claude-api hillclimb` workflow removes that routine. When an assistant turn's `content` in a trace (the verbatim conversation saved per case and rep) contains a fenced code block tagged `html`, `svg` or `json`, the viewer adds a "> Render" toggle by itself. The runner writes nothing extra:

````json
{"role":"assistant","content":"Here is the divider:\n```svg\n<svg>...</svg>\n```"}
````

Two conditions apply. The turn must carry no `attachments`, since their presence suppresses the toggle for that turn's fenced blocks. And the report must be the full viewer, because the lite report only links the trace file and renders no fenced content.